Olu is automating a nightly report, and Claude Code assembles a shell command that includes a `cat` with no file and nothing fed into it. A message about that `cat` command comes back, containing:

```
has nothing to read, so it could wait forever
```

Claude Code is pointing out that this `cat` has no input, so it could sit waiting with no end. There are two fixes, and both go through Claude: ask it to remove the command, or ask it to give the command input. Olu looks at what the step was meant to do. If the `cat` is a leftover, he says, "Remove that `cat` command." If it was supposed to print the report, he says, "Give `cat` the report file as input."